**A replacement Linked billing app starts from scratch**

A new Linked billing app is required if an organization deleted its earlier one and wants to bill requests to linked customers again. In the Claude Platform OAuth beta, the replacement gets a new client ID and begins in testing, the stage where only named test users can link. Each customer has to link the new app. The spend caps that customers set on the old app, which limited monthly billing, don't carry over.